**Null check needed on a project's `tags`? And what's the 503?**

Skip the null check, because `tags` is never `null`. In Claude's Compliance API for Claude Enterprise organizations, Get project details returns a project's tags as an object that maps each tag's key to its current value, such as `{"cost_code": "CC-4410"}`. You get `{}` in cases such as a deleted project or an organization that isn't eligible for tags.

A 503 error comes back if the API can't read the tags, so retry the request with backoff.

One more thing to plan for: List projects doesn't return tags at all. To collect them, call Get project details for each project.